Helen leads a team of four lawyers and has an hour booked to decide where automation might help, but she has no agenda. Anthropic's legal team faced the same starting point before building its Claude workflows, as recounted in Anthropic's December 2025 article. The team gathered in a conference room and whiteboarded its pain points, asking what drained their energy, what felt repetitive, and what kept them from impactful work. The resulting list was long. It included marketing review turnaround that stretched for days, contract redlining that ate up hours of manual comparison, privacy impact assessments that followed similar patterns yet required recreating formats from scratch, and even physical mail triage. Helen can put those same three questions on her own whiteboard.